**My review UI for Claude Managed Agents has a "submit all decisions" button. Must the backend loop and fire one request per pending tool call?**

No loop of requests is needed. Several `user.tool_confirmation` events, the events that approve or reject paused tool calls, can travel together in one `events` request. Each names its own call and has its own result, so one submission can allow a call and deny another:

```json
{ "type": "user.tool_confirmation", "tool_use_id": "sevt_abc123", "result": "allow" }
{ "type": "user.tool_confirmation", "tool_use_id": "sevt_def456", "result": "deny", "deny_message": "Read .env.example instead" }
```

Set every `tool_use_id` to the `sevt_...` event ID of the triggering tool-use event. Include only calls whose `evaluated_permission` is `"ask"`, since a confirmation for any other event is rejected with a 400.